`workflow_run.created` is a Claude Managed Agents (beta) event announcing that a workflow run now exists. It is delivered on the session's stream when the agent has dynamic workflows turned on. The event holds `workflow_run_id`, the `name` and `description` of the run, and `phases`, which lists the phases declared for that run. In the C# and Go SDKs these fields are `WorkflowRunID`, `Name`, `Description` and `Phases`. A status event for the run comes after it, with one exception: following an interrupt, that status event might never arrive.